Leaving INSERT mode for NORMAL mode in Claude Code's vim mode takes one key press, and that press does not run the `chat:cancel` action from the keybinding system. Users who have switched on vim mode with the Editor mode setting in `/config` should expect a mode change from this key instead of a cancel. The key that behaves this way is Escape.